# Decision guide: a Claude Code project or something else?

Projects, in public beta on Pro, Max, Ultra, Team, and Enterprise plans, let Claude run a stream of related tasks as parallel threads from one conversation. A project draws down your plan faster than a single session does, so work through these questions before creating one.

**1. Is it one task that fits in a session?** For "Fix the flaky login test," start a cloud session yourself.

**2. Is it one recurring task with no conversation around it?** "Post a dependency report every Monday" belongs in a cloud scheduled task created on its own.

**3. Does the work depend on your machine?**
- If every task needs a local database, a device emulator, or an API behind your VPN, use a local session. Agent view lets you run several at once.
- If local files are the only dependency, upload them to the project.
- If only the occasional task needs a local database or tool, keep the project and ask Claude to run that one thread on your computer.

**4. Will several people give Claude work and steer it together in a Slack channel?** Claude Tag is the better fit for that arrangement.

**5. Does the goal outlast one session and keep producing tasks?** That is when a project is worth creating. "Bring every service up to the new lint config" is a typical case: one goal spans many repositories, and Claude can run a thread per repository, each with its own pull request.